**Showing a "backup model replied" badge in a chat UI**

*Claude API, server-side fallback beta. I'd like to flag replies that a substitute model wrote after a refusal. What's the reliable check?*

Scan `usage.iterations` for an entry whose `type` is `fallback_message`. In Python, with the response JSON parsed into a dict:

```python
def fallback_ran(response):
    return any(
        entry["type"] == "fallback_message"
        for entry in response["usage"].get("iterations", [])
    )
```

A check based on `fallback` content blocks would miss some turns. With sticky routing, once a fallback model has answered, later requests in that conversation that set `fallbacks` go straight to it. Those turns contain no `fallback` block and no iteration for the requested model, but they do contain the `fallback_message` entry. When your requested model answers by itself, that entry is absent.